**Agent Skills: Anthropic's expertise or your own**

Agent Skills extend what Claude can do in the Claude API, and the expertise can come from two places. Pre-built Skills, provided by Anthropic, add specialized expertise for work such as creating documents, analyzing data and processing files. Custom Skills are ones you build, carrying expertise specific to your domain. The Agent Skills Cookbook contains examples of building custom Skills.